**Q: How is the performance part of OEE worked out in Claude for Manufacturing, and what does a result over 100% mean?**

The OEE reference in the daily-production-report skill gives this formula:

```
Performance = (ideal cycle time × total count) / run time
```

Ideal cycle time comes from the routing's standard time for the operation. Where a plant's routing standards are stale or absent, performance cannot be computed.

A value above 100% means the part ran faster than its standard. According to the reference, that usually means the standard is wrong "rather than the machine being miraculous," and the skill has Claude report it as a finding about the standard.